**Q: Am I right that it wasn't only Brendan MacLean, and the rest of the Skyline team took up Claude Code too?**

You are. Anthropic's article on the MacCoss Lab reports that MacLean's developers came to barely write code themselves, largely instructing Claude Code instead, and that they use it to autonomously generate automation scripts and MCP implementations. One developer who had been skeptical of agentic coding tools built and shipped a new plotting extension for Skyline, the lab's protein analysis software, and credited Claude Code. The extension is a mobilogram pane, which visualizes ion mobility data. "I am seeing almost everyone taking on fun new features that they might have felt too buried in other work to attempt," MacLean says.